Anthropic's Enterprise AI Transformation Guide suggests starting small, with one or two initial AI pilot projects. The projects selected should demonstrate AI's value and build organizational capability at the same time. The guide adds that these pilots should span different business functions so that they showcase AI's versatility.